Configured as an archiver, Inference hooks give a Claude Enterprise organization a push-based alternative to polling the Compliance API. Anthropic sends the conversation transcript for each governed request to the organization's AI security server, the HTTPS service that normally decides whether a request proceeds. The server archives the transcript as it arrives and answers with the same verdict every time:

```json
{"action": "allow"}
```

With that response, inference proceeds normally.